Whatever is saved to a Claude Managed Agents memory store (public beta) returns word for word in later contexts. That persistence suits preferences and project notes, and it is the reason for a firm rule about secrets: tokens, API keys and other credentials are never to be stored there. One write would be enough to repeat the value in each subsequent session that mounts the store. A secret goes in a vault instead, as an `environment_variable` credential.